The help desk of a school-bus contractor keeps asking, "Which systems can Claude log in to?" A developer decides to answer with a simple web page: an overview plus a detail view for each login.

Two read endpoints of the Claude Tag API cover this. The API is in beta and limited to Claude Enterprise organizations. Under `https://api.anthropic.com/v1/organizations/claude_tag/bundles/{bundle_id}`, `GET /credentials` returns the Bundle's credentials as a paginated list, so the overview has to go through every page of results. `GET /credentials/{credential_id}` returns one credential for the detail view. Either way, the `auth` object in the response leaves out its secret fields, so the page can show names and hosts but never a stored password, token or key. Requests use an Enterprise Admin API key and the Claude Tag API headers.